Anthropic's client-side MCP helpers translate in the space between two SDKs. One is an MCP SDK for your language, such as the TypeScript MCP SDK, which holds your connection to a Model Context Protocol (MCP) server. The other is the Anthropic SDK, which calls the Claude API. The helpers convert MCP types to Claude API types, so you don't write that conversion by hand. They apply when you manage the MCP client connection yourself, for example to a local stdio server or to use MCP prompts and resources. Install both SDKs to use them.